An engineering firm's Express service screens prompts to Claude from behind nginx. Short chats are inspected, but long conversations with big specification files never show up in its logs.

Small body limits are the likely cause. Inference hooks, a Claude Enterprise feature, send the firm's AI security server the transcript of each governed request untruncated and ask for an allow or deny verdict. In practice the model's context window keeps bodies under about 10 MB, but the protocol allows up to 64 MiB. Common defaults are much smaller: nginx `client_max_body_size` is 1 MB, and Express `express.json()` accepts 100 kB.

A rejected body counts as a webhook failure. When failure handling is set to **Allow the request**, an oversized prompt then reaches the model uninspected. The developer raises both the nginx and Express limits to accept the full 64 MiB.